**Q: Who needs to be available on the customer's side before I switch their billing to another Claude org, and why does timing matter?**

You need a person with the Admin or Billing role in the other organization, the one that will pay from now on. Start only when that person is ready to approve.

Timing matters because the switch opens a billing gap. In Linked billing, moving a customer means unlinking them and linking them again. From the unlink until you exchange the code of an approval for the other organization, requests that bill the customer are refused. If the approver is away when you unlink, the refusals last until they approve and your code exchange goes through. Linked billing is part of Claude Platform OAuth, a Beta Service that can change and might not suit production use.